**Distributing MCP servers to developers through a gateway**

An organization can hand MCP servers to every developer matched by a Claude apps gateway policy, provided both clients and the gateway server run Claude Code v2.1.259 or later. Invalid definitions are caught early: the gateway runs Claude Code's own client-side rules against every entry during boot, and it won't start if one fails, reporting which entry was at fault. The servers are listed in the policy's `cli` block under `managedMcpServers`.